**The `references/` folder in a skill**

`references/` is an optional folder in a custom skill for Claude. It holds longer background documentation that Claude reads only when a step calls for it, which keeps that material from crowding `SKILL.md`, the skill's main instruction file. Mention each reference file by path at the step where Claude needs it. A brand-guidelines skill might keep its writing rules in `references/voice-and-tone.md` and point to them this way:

```markdown
2. For wording, follow `references/voice-and-tone.md`.
```